One customer out of forty never works. A fleet-maintenance report generator bills each trucking firm for its own Claude API usage, and this firm connected successfully, but each request charged to it returns 403 `user_profile_not_billable`. The same credential bills the other firms without trouble.

The generator uses linked billing, in beta under Claude Platform OAuth, which requires the customer's organization to pay Anthropic directly. A completed link doesn't prove eligibility: some organizations billed through a cloud marketplace can link, and then every request billed to them gets this error.

The developer can't see the organization's status from their side, so the next step is a question to the firm: how does your organization pay for its Claude API usage? If the answer is a cloud marketplace, linking the same organization again won't help.